Restoring the database of a self-hosted Claude Managed Agents server takes more than the data, because the stored credentials are encrypted and the restored database requires the same key. For that reason a Kubernetes install includes keeping an off-cluster copy of `CMA_STORE__CREDENTIALS_ENCRYPTION_KEY`. The scratch file used during setup gets the opposite treatment. Once the Kubernetes Secrets exist, remove `secrets.env`, the mode 600 file containing `PG_PASSWORD` and `UPSTREAM_KEY`. Deleting it does not lose the database password, which `cma-server-db` retains.